A .NET developer building a marina's desktop app keeps a switch statement that maps function names from Claude to C# methods, with schemas stored in another class.

The beta tool runner in the Anthropic C# SDK runs tools when Claude calls them. Each tool is a `BetaRunnableTool` that holds a `Definition` with a JSON schema and a `Run` delegate, which executes when Claude calls that tool:

```csharp
using System.Text.Json;
using Anthropic.Helpers.Beta;
using Anthropic.Models.Beta.Messages;
using InputSchema = Anthropic.Models.Beta.Messages.InputSchema;

var getWeatherTool = new BetaRunnableTool
{
    Name = "get_weather",
    Definition = new BetaTool
    {
        Name = "get_weather",
        Description = "Get the current weather in a given location.",
        InputSchema = new InputSchema
        {
            Properties = new Dictionary<string, JsonElement>
            {
                ["location"] = JsonSerializer.SerializeToElement(
                    new { type = "string", description = "The city and state, e.g. San Francisco, CA" }
                ),
            },
            Required = ["location"],
        },
    },
    Run = (toolUse, _) =>
    {
        var location = toolUse.Input["location"].GetString();
        return Task.FromResult<BetaToolResultBlockParamContent>(
            $"Weather in {location}: 20°C, sunny"
        );
    },
};
```

The schema and the method body now sit in one object per tool, and the runner handles the dispatch that his switch statement performed.